`axt-verify` is Anthropic's open-source verifier for the Access Transparency transparency log, a beta feature read through the Claude Compliance API. The log is an append-only, cryptographically signed record of an organization's Access Transparency events. The verifier is a single Go binary that runs on your own infrastructure, and installing it requires Go 1.27 or newer:

```bash
go install github.com/anthropics/axt-verify/cmd/axt-verify@latest
```

Teams that need their own implementation can write a custom verifier instead, built on a tlog-tiles library that supports ECDSA note keys.